# Link in Claude Duet: how approved payments work

Link is Stripe's digital wallet. When a user connects it to Claude Duet, Claude Duet gains a way to pay for purchases that the user has approved. The feature is available only in Claude Duet, a research preview for Pro and Max plans in the US, and it requires a US payment method. For now, Link isn't available in Claude, Cowork, or Claude Code.

Three mechanisms shape every payment.

**Approval comes first.** Claude Duet is designed to ask the user before each purchase. The user approves a maximum amount in the Link app, and until that happens Claude Duet can't pay with Link.

**Approval and the final charge are separate events.** At the moment of approval, Link may place a temporary authorization on the payment method that the user selected. The final charge is completed only if the merchant completes the purchase. One consequence is that a purchase that fails may still show up as pending on the selected funding method for a time.

**The card is used once.** Claude Duet pays with a one-time card. That card is scoped to the merchant and the amount, and it works only for the purchase it was issued for. A second purchase needs its own approval and uses its own one-time card.

Taken in order, a payment moves from Claude Duet's request, to the user's approval in Link, to a possible temporary authorization, and finally to a charge on completion by the merchant.